**Review Comments on a Draft Claude Cowork Rollout Plan**

A colleague drafted four items for an organization's launch of Claude Cowork. Each draft line is followed by the reviewer's comment.

> Launch email: "Ask Claude Cowork anything and get quick answers."

This sets the wrong expectation. Claude Cowork operates on a user's files, tools and browser and returns completed work, and that differs from putting questions to Claude. Rewrite the email around delegation, and carry the same idea into every later message: users describe a task, provide context and tools, define what good looks like, and come back to a deliverable.

> All-Staff 101: "Interface tour, then a file access walkthrough. Attendees try a task afterward on their own."

Reverse the structure. In this 30–60 minute workshop, every attendee should complete a real delegation-style task before the session closes, and the result should be a deliverable, not a chat reply. Teach the interface and file access as they come up during that task.

> Connector notice: "A new connector is approved. No action needed."

Verify that claim first. A connector links an app or service to Claude, and many cannot be used until each person links their own account. If this one requires individual OAuth setup, the notice needs directions for authenticating.

> Survey: "How useful is Cowork overall?"

The question is too general. Tie the survey to specific workflows and repeat it periodically. Build it on the three value questions: what work now gets done that was not feasible before, which business outcome that new work connects to, and what any reclaimed time is going toward.